Sessions hold state in Claude Managed Agents (beta), and their transcripts remain in place until someone deletes them. A developer calling `/v1/sessions`, `/v1/agents` or `/v1/environments`, or configuring permission policies for an agent's tools, should plan around that persistence. In data handling terms, the product is not eligible for zero data retention (ZDR), apart from self-hosted Managed Agents under Legacy ZDR.